**How many CA certs can one tunnel have in the Claude API's Tunnels API?**

Two at most, counting only the non-archived ones. A certificate that is still in the tunnel's trusted set shows `archived_at` as null in its `BetaTunnelCertificate` object, and those are the certificates the limit counts. An archived certificate has a datetime in `archived_at` and falls outside the count. Keep the cap of two in mind before calling `POST /v1/tunnels/{tunnel_id}/certificates` to register another one. The Tunnels API is in research preview, requires the `anthropic-beta: mcp-tunnels-2026-06-22` header, and may change without a deprecation period.